**Onboarding letter: your first run of `/claude-api latency-optimize`**

Welcome to the team. You'll be looking at response times in our Claude API assistant, so here is what to expect from the latency workflow and what to bring to it.

Don't prepare for a long interview. Setting aside its questions about restrictions such as cost and quality, the first reply asks you to decide one thing at most, and often nothing. That question sits below the findings and covers only what your request and our repository leave open. We have several workloads, so it may ask which one you mean.

You will probably wonder whether our long prompt is to blame. A useful answer has three parts: what the prompt contains, what could be removed, and which part of the wait a shorter prompt actually moves. The latency guide treats this as its Input tokens lever. Insist on the third part before cutting anything.

If you tell it that prompt caching seems broken, it reads our request loop. You can do the same reading yourself. Confirm that a cache breakpoint is set. Then trace the earlier messages, the `system` prompt and the `tools` list from one call to the next, looking for any code that edits, trims or reorders them.

Timing changes costs real API money, and the workflow asks before spending it. Expect that request only after you have answered the restriction questions, which arrive through the multiple-choice `AskUserQuestion` tool. The price reflects your answers, and the request is the last thing in the turn. The workflow avoids printing it ahead of the tool call, because a request placed there never gets a reply.